An organization may still see a Claude connector's OAuth credentials form after the developer has stopped requesting credentials. The form remains for that organization for as long as anyone in it has the connector. Existing connections aren't switched either, and those created with a client that a user typed in continue with those same credentials. This is how Claude handles a connector moving away from credentials entered at connection time, known as `custom_connection`.